**Choosing which MCP revision to build on**

A game studio's tools engineer, Hana, finds several editions of the same protocol specification and needs to know which is safe for a new asset-pipeline server, which is unfinished and which is frozen.

The Model Context Protocol (MCP) answers this by marking its specification revisions with one of three labels:

- **Draft**: still in progress and not yet ready for consumption.
- **Current**: the current protocol version, ready for use, which may continue to receive backwards compatible changes.
- **Final**: a past, complete specification that will not be changed.

For new work Hana should pick the Current revision, `2026-07-28`, and expect that its text may still gain compatible changes. She should not ship against a Draft. A Final revision is a fixed reference for software written against an older version of MCP.